**Why does the mcp-builder SDK v2 example define its own error class rather than throw a plain `Error`?**

The custom class keeps the HTTP status on the error, which lets callers tell a 404 from other failures. In the MCP TypeScript SDK v2 example from Anthropic's mcp-builder skill, `ApiError` extends `Error` and stores the status through `constructor(readonly status: number)`. Its message comes from `httpErrorMessage`, the example's function that turns a status into advice on recovery.

```typescript
class ApiError extends Error {
  constructor(readonly status: number) {
    super(httpErrorMessage(status));
  }
}
```

The upstream request helper throws it whenever `response.ok` is false:

```typescript
if (!response.ok) throw new ApiError(response.status);
```